**Gaps in traceability make the suspect scope larger**

A narrower suspect scope produces a better-looking number, but Claude is told never to shrink the scope for that reason. When traceability is incomplete, the instruction runs the other way: the scope grows, and Claude explains the reason for the growth. The suspect scope is one of four things that a quality owner confirms at Gate 1. These instructions come from `inspection-to-capa`, the corrective-action chain skill in Anthropic's Claude for Manufacturing plugin.